A green "done" badge lights up on a dance studio network's admin page as soon as its bulk Claude job finishes, yet managers keep finding classes with no description. The badge is wired to the job's overall status and nothing else.

In the Message Batches API, a `processing_status` of `"ended"` means that processing is over, not that every request worked. An ended batch can include failed requests. The Anthropic Python SDK exposes the totals on the batch object:

```python
batch = client.messages.batches.retrieve(message_batch.id)
if batch.processing_status == "ended":
    print(f"Succeeded: {batch.request_counts.succeeded}")
    print(f"Errored: {batch.request_counts.errored}")
```

`client` is an `anthropic.Anthropic()` client, and `message_batch` came from `create`. The admin page can display both counts beside the badge. To find the affected classes, the code iterates `client.messages.batches.results(message_batch.id)`, where each result has its own outcome in `result.result.type`.